Bringing a tool definition into context at the moment it is needed, and not before, is a specific case of a wider idea in context engineering. On the Claude API, Claude 4.5 and later models get this behavior from the tool search tool, which loads definitions marked `defer_loading: true` once a search discovers them. The broader principle that this on-demand loading illustrates is called just-in-time retrieval.